**Q: There's money for only so many repeat eval runs in our Claude cost search. How do I decide which configurations get them?**

Let the round-0 diagnostic decide. That is the early profile of output-token share, turns per task and effort sensitivity, taken before the model × effort grid is searched. An output-heavy, multi-turn, effort-sensitive workload tends to find its winner near the low-effort cells of the top rows (the most capable tiers), so put repeats there. For an input-heavy, single-shot, effort-flat workload, save them for the bottom rows.

The diagnostic's authority ends at that allocation. Both workload types begin the staircase walk, the cell-by-cell path through the grid, at the same entry cell: the highest cost-plausible new-generation tier at low effort.